**Limiting test output to 100 lines in Claude Code**

To have Claude see only the tail of a test run, append `2>&1 | tail -n 100` to the command before Claude Code executes it. The Bash script below does so when the command matches its pattern for `npm test`, `pytest`, or `go test`, and prints `{}` otherwise. It captures its input with `cat`, parses it with `jq` (which must be installed), and hands back the new command through the `updatedInput` field of a PreToolUse hook.

```bash
#!/bin/bash
input=$(cat)
cmd=$(echo "$input" | jq -r '.tool_input.command')

# If running tests, keep only the last 100 lines
pattern='^(npm test|pytest|go test)( [^;&|<>`$#\\[:cntrl:]]*)?$'
if [[ "$cmd" =~ $pattern ]]; then
  filtered_cmd="$cmd 2>&1 | tail -n 100"
  echo "$input" | jq --arg filtered "$filtered_cmd" \
    '{hookSpecificOutput: {hookEventName: "PreToolUse", updatedInput: (.tool_input + {command: $filtered})}}'
else
  echo "{}"
fi
```